**Does a normal response from Claude confirm that my Sealed Safety Data was stored?**

*New to Enterprise Frontier Safeguards (EFS). I figured a request would fail immediately if our S3 bucket couldn't be written to.*

A successful request confirms nothing about the bucket. With customer-owned Amazon S3 storage in EFS (beta), requests keep working for a grace period of up to 24 hours while Anthropic can't write there. Only after that might Anthropic refuse requests to the workspace.

Meanwhile the data is at risk. Anthropic retries the writes, but for a limited time, and it doesn't send the Sealed Safety Data to Anthropic-managed storage as a substitute. To see whether writes are landing, look in the bucket itself for new objects under `slab/` or `safeguards-data/slab/` while you send requests.